**Q: Where can I read about Anthropic's server locations, EU hosting in particular? Also government requests for user data.**

Anthropic treats these in two separate articles in the Anthropic Privacy Center (privacy.claude.com). On hosting, the article is "Where are your servers located? Do you host your models on EU servers?", which takes up both server location in general and the EU question. On requests from governments, the article is "What is Anthropic's policy for handling governmental requests for user information?" Both belong to the Commercial Customers collection, whose scope is the API, the Console, and the Team and Enterprise plans.